**`act.attested_by`: reserved, usually absent**

`act.attested_by` is a reserved field in the `act` delegation chain of a Claude Code self-hosted environment session token, the JWT stored in `CLAUDE_CODE_SESSION_ACCESS_TOKEN`. It is set aside for the upstream identity provider's attestation for the user who created the session. Expect it to be missing, and build nothing that depends on it. The field for keying identity is `act.sub`, which holds `user:<id>` or `agent:<id>`. Self-hosted environments are in public beta on Team and Enterprise plans.